# Reference card: choosing the `Resource` for IAM actions on Claude Platform on AWS

Claude Platform on AWS controls access through AWS IAM, using standard policy syntax to allow or deny API actions per workspace. Its actions are written `aws-external-anthropic:<Action>`, and `aws-external-anthropic` is also the SigV4 service name. Not every action binds to a workspace, so the `Resource` value needs care.

The table lays out a policy for a SigV4 caller that may run real-time inference but no batch processing. Unprefixed names belong to the `aws-external-anthropic` namespace.

| Effect | Actions | Resource |
| --- | --- | --- |
| Allow | `CreateInference`, `CountTokens`, `GetModel`, `ListModels`, `GetWorkspace` | `arn:aws:aws-external-anthropic:*:*:workspace/*` |
| Allow | `ListWorkspaces`, `sts:TagGetWebIdentityToken` | `*` |
| Allow, with a condition on audience and calling service | `sts:GetWebIdentityToken` | `*` |
| Deny | `CreateBatchInference`, `GetBatchInference`, `ListBatchInferences` | `*` |

Three rules explain the less obvious entries.

**Account-scoped actions take `*`.** `ListWorkspaces` operates on the account rather than on one workspace. Pairing it with a workspace ARN has no effect, which is why it sits apart from the first row.

**One batch action covers two routes.** `GetBatchInference` authorizes reading a batch's metadata and also reading its results. The Deny row closes both reads with that single name.

**API keys add one action.** The table assumes SigV4 signing. A principal that authenticates with an API key also needs `aws-external-anthropic:CallWithBearerToken`. It is an authentication-layer action with no route of its own and no binding to a workspace ARN, so it joins `ListWorkspaces` in the second row:

```json
{
  "Effect": "Allow",
  "Action": [
    "aws-external-anthropic:ListWorkspaces",
    "aws-external-anthropic:CallWithBearerToken",
    "sts:TagGetWebIdentityToken"
  ],
  "Resource": "*"
}
```